**Decision guide: which kind of Claude artifact do you have, and what can it do?**

Where and when an artifact was made determines its rules.

| Kind | How to recognize it | What to know |
|---|---|---|
| New artifact | Made in a chat on or after September 16, 2026 | It stores data without publishing, by default up to 100 MB and 25,000 documents (saved records), whichever comes first. |
| Legacy artifact | Made in a chat before September 16, 2026 | Storage needs publishing, is text only, and stops at 20 MB per artifact. |
| Live artifact | Made in Claude Cowork before August 19, 2026 | It keeps working but can't be edited in place. |
| Claude Code artifact | Published from a session's output | It's an interactive page at a private URL that updates in place as the session continues. |

Storage of either kind applies to Pro, Max, Ultra, Team, and Enterprise plans, on Claude on the web and Claude Desktop.

**If you want to test saving data while you build,** a new artifact fits. In a legacy one, storage operations don't succeed until you publish.

**If your legacy tracker needs to hold images, files, or binary data,** its storage can't take them. Be careful when retiring it, because unpublishing a legacy artifact deletes all of its stored data permanently.

**If you want teammates to see a coding session's results,** such as annotated pull-request diffs or a dashboard of session data, publish from Claude Code and share the page. That option comes with every plan that includes Claude Code.

The word "live" appears twice here. A Claude Code page is live in that it updates with the session, while "live artifact" is the name for the older Cowork kind.